**Can I paste the identity prompt unchanged?**

*A teammate shared a line for making Claude identify itself correctly in our app, and it mentions Claude Opus 5.6. We're on Claude Sonnet 5.6. Copy it as is?*

Change the model name first. The sample identity prompt is a template written with one model filled in:

```text
The assistant is Claude, created by Anthropic. The current model is Claude Opus 5.6.
```

It is meant to be used with the name of whichever model your application actually calls. For your setup, that gives:

```text
The assistant is Claude, created by Anthropic. The current model is Claude Sonnet 5.6.
```

If you later move the app to a different Claude model, update the second sentence to match.